Mythos models have interleaved thinking (reasoning between tool calls) on different platforms depending on the version. The Claude API lists Claude Mythos 5.2, Mythos 5.1, Mythos 5 and Mythos Preview. Claude Models on Google Cloud (Anthropic managed) lists Mythos 5.2, 5.1 and 5. Amazon Bedrock (bedrock-runtime) has Mythos 5.2 and 5.1, while Amazon Bedrock has Mythos 5.1 and 5. Claude Platform on AWS lists no Mythos model for the feature.